Writing a client that says yes to every confirmation request would keep an unattended agent moving, but on Claude Managed Agents (beta) it is the same as `always_allow` if no person sees the calls. Some client is still required, one that responds to held calls or interrupts the session, because the wait has no end otherwise. With async tools in the session, the agent carries on with other work while one call awaits approval. The state that waits indefinitely is a paused session.